**How far can I trust Claude's coordinates unattended?**

*The demo on three forms looked perfect, and my manager wants the whole archive processed tonight. The prompt just says "find the fields." Anything wrong with that?*

Two things are worth fixing first. Claude's spatial reasoning has limits, so three good results don't prove the rest will line up.

First, tighten the prompt. Coordinate accuracy is best when you state the format you expect, such as "Return each field's bounding box as `[x1, y1, x2, y2]` (top-left and bottom-right corners) in pixel coordinates."

Second, spot-check visually before you process at scale. Draw the returned boxes over a sample of the forms and confirm they land on the right fields. That same check exposes resize mismatches, because Claude's coordinates describe the resized image.